To swap one piece of a file for another, Claude sends three values in its tool use request: the file path, the text to remove and its replacement. The `input` of such a request can be:

```json
{
  "command": "str_replace",
  "path": "primes.py",
  "old_str": "for num in range(2, limit + 1)",
  "new_str": "for num in range(2, limit + 1):"
}
```

The developer's application reads these values, edits the file and reports back. This is the `str_replace` command of the Claude API text editor tool. Adding text at a given line number uses the tool's `insert` command.